**Q: I assumed Claude through Microsoft Foundry tops out at 200k tokens of input. Do I need another platform to fit something longer?**

No. On Microsoft Foundry the context window is 1M tokens for every available Claude model apart from two. Claude Opus 4.5, which is deprecated, and Claude Haiku 4.5 each have a 200k-token context window.

If your deployment uses one of those two, 200k is the real limit, and a longer window means deploying a different model. Claude Haiku 5.5 (`claude-haiku-5-5`), Claude Sonnet 5.6 (`claude-sonnet-5-6`) and Claude Opus 5.5 (`claude-opus-5-5`) are examples of Foundry models with the 1M-token window, and all three can be hosted on Azure or hosted on Anthropic.